**Decision guide: `query()` or `ClaudeSDKClient` for research with the Python Claude Agent SDK**

Start by checking that the task suits a research agent at all. Such an agent gathers information from external systems, such as web search, and synthesizes what it finds. It does its best work when the question does not contain the information needed to answer it, and when the best sequence of steps only becomes clear while exploring. Competitive analysis, technical troubleshooting, literature reviews and investigative journalism all have this shape.

Next, decide whether the agent must remember earlier turns. The SDK's `query()` creates independent, stateless sessions. `ClaudeSDKClient` is stateful, meaning that it maintains the conversation across several queries.

| Your situation | Use |
|---|---|
| Each research question stands on its own | `query()` |
| Unrelated tasks are processed in parallel | `query()` |
| Every run needs fresh context | `query()` |
| An investigation spans several turns, each building on earlier findings | `ClaudeSDKClient` |
| The research is refined iteratively | `ClaudeSDKClient` |
| A complex analysis needs sustained context | `ClaudeSDKClient` |

An analyst who wants one separate summary for each of several unrelated markets fits the upper rows. An engineer who has the agent analyze a chart and then asks it to find news that validates those findings fits the lower rows, because the second request depends on the first answer.

Both choices describe a single agent. For work divided among several agents, the Claude Cookbook follows its September 12, 2025 recipe "The one-liner research agent" with the chief of staff agent notebook, which moves to multi-agent orchestration. It teaches how to run specialized subagents under a coordinating agent, how to implement governance with hooks and custom commands, and how to adapt output styles for stakeholders such as executives and technical teams.